Samir runs the software side of a small brewery. He wants Claude to use his unit-conversion function and had planned to write a separate server program, start it alongside his app and keep the two running together.

The Python Agent SDK's `create_sdk_mcp_server()` creates an in-process MCP server, one that runs within his Python application. It takes a unique `name`, a `version` string that defaults to `"1.0.0"`, and `tools`, a list of functions decorated with `@tool` that defaults to `None`.

```python
from claude_agent_sdk import tool, create_sdk_mcp_server, ClaudeAgentOptions


@tool("to_pints", "Convert litres to pints", {"litres": float})
async def to_pints(args):
    return {"content": [{"type": "text", "text": f"{args['litres'] * 1.76} pints"}]}


server = create_sdk_mcp_server(name="brewery", tools=[to_pints])
options = ClaudeAgentOptions(
    mcp_servers={"brewery": server},
    allowed_tools=["mcp__brewery__to_pints"],
)
```

The call returns an `McpSdkServerConfig` object, which he passes to `ClaudeAgentOptions.mcp_servers`.